**I've worked with the Claude Enterprise Analytics API for a while. My understanding is that, before the November 2026 change, a chat kept counting as a session on later days once it had moved into a sandbox. Is that right?**

That's right. Under the old rule, the Claude Enterprise Analytics API counted a chat as a session after the chat moved into a Cowork cloud sandbox, where Claude runs code, and this included later days. The change Anthropic announced on Nov 20, 2026 began replacing that rule. Under the new one, a chat in Chat and Cowork unified counts as a session from the first time each UTC day that Claude successfully runs a Bash command or creates or edits a file in it, until that day ends. Chats move to the new rule gradually.